**Attribution of Claude Tag actions in channels**

Claude Tag, the Claude agent that people tag in Slack, has its channel actions attributed to its own accounts. A message it posts in Slack comes from the Claude app. A pull request it opens on GitHub shows the Claude GitHub App as the author. This follows from how Claude Tag works in channels, where it acts with its own service accounts rather than as a specific user.